**Q: A colleague keeps mentioning Claude Science. What is it, and do I have to be at my desk to use it?**

Claude Science is a set of tools for scientific research that gets added to Claude. It is in beta and needs a Pro, Max, Ultra, Team or Enterprise plan. After it's turned on, you can use it in chat on the web, on desktop and on mobile, so you aren't tied to one machine.

The work is shared. You point Claude at your raw data and steer the analysis, and Claude does the hands-on part: it cleans the data, writes the code, runs it, and produces the figures for your paper.